October 7, 2026 was the date on which Claude Desktop releases older than v2.26454.0 stopped accepting one gateway authentication value in third-party deployments. Version v2.26454.0 (2026-10-06) removed that deadline for itself and for subsequent releases: provided `inferenceCredentialKind` was left unset, they continued to interpret the value as `inferenceCredentialKind: "interactive"`. The setting with the lifted end date was `inferenceGatewayAuthScheme: "sso"`.